The Modal self-hosted sandbox demo in Anthropic's claude-quickstarts repository keeps the SDK's default idle policy. Its runner, the `sandbox_runner.py` process inside each session's Modal Sandbox, exits 60 seconds after a `session.status_idle` event with `stop_reason: end_turn`. Any other event resets that clock. Separately from the idle policy, the Modal Sandbox has a hard timeout of one hour.